Signals of intensity, in the synthesize-research skill of Anthropic's product-management plugin (anthropics/knowledge-work-plugins on GitHub), are clues to how much an issue matters to an interview participant. The skill lists four. Emotional language covers frustration, excitement and resignation. Frequency is how often the participant encounters the issue. Workarounds are measured by how much effort the participant spends working around the problem. Impact is the consequence when things go wrong.